Claude Desktop on Amazon Bedrock is the Claude desktop app pointed at a company's own Amazon Bedrock, where Amazon Web Services (AWS) serves Claude. With that setup, prompts and outputs stay inside the company's AWS boundary. Anthropic names deploying it as one of four paths for running Claude on AWS in its webinar "Enterprise Transformation with Claude on AWS: Paths to Production".